Sam prints Claude's raw response in a Ruby script and finds a mixed list: some entries hold words for the user, while others ask for a tool to be run. He wants to separate them reliably.

In the Anthropic Ruby SDK, the blocks in `response.content` are told apart by class. The Ruby Model Context Protocol (MCP) client tutorial does it with `case`:

```ruby
tool_uses = []
response.content.each do |block|
  case block
  when Anthropic::Models::TextBlock
    final_text << block.text
  when Anthropic::Models::ToolUseBlock
    tool_uses << block
  end
end

return final_text.join("\n") if tool_uses.empty?
```

An `Anthropic::Models::TextBlock` carries text in `block.text`. An `Anthropic::Models::ToolUseBlock` is a tool request with `id`, `name` and `input`. `final_text` is an array created before the loop. Once a response has no tool-use blocks, the method returns the collected text joined by newlines.